When a sandboxed command in Claude Code failed immediately on a site that was not yet allowed, and the question about it showed up as a card only once the turn ended, that was the behavior introduced on December 16, 2026. The card offered two shortcuts: `Ctrl+X Y` for permanent permission and `Ctrl+X O` for permission lasting the session, with Claude retrying afterward. Version 2.1.349 listed this as a change to the sandbox's network prompt.